Why might a streamed `claude-opus-5-6` response contain answer text and no thinking block, even though the Messages API request included the `thinking` parameter? The model may have determined that it would not think for that request. On requests where it does think, the thinking block arrives first and the text block follows, so check each block's type instead of relying on its position. This behavior, where Claude makes the choice, comes with adaptive thinking, requested as `thinking={"type": "adaptive", "display": "summarized"}` in the Python SDK when a summary is also wanted.